**The session reports `idle`, so it's safe to archive or delete it, right? It has a paused workflow run.**

No, `idle` alone is not enough. In Claude Managed Agents (beta), a dynamic workflow run stays open until it ends, paused or not. While one is open, the server might refuse an archive or delete with a 400, where `error.details.error_code` can be `"workflow_run_open"`, whatever status the session reports. It might instead accept the request and end the run, so send neither while you still want the run's work.

The safe order has two steps. First ask the agent to stop its runs with a `user.message`, or wait for each run's `workflow_run.status_ended`, keeping in mind that a paused run might not end by itself. Then send the archive or delete when the session is `idle`.